# Sample message: what to put in your first EFS note to the Anthropic account team

Companies that offer Enterprise Frontier Safeguards (EFS) to their customers on Claude Platform on AWS or Claude Models on Google Cloud (Anthropic managed) depend on their Anthropic account team for several parts of the setup. One message can raise most of them. This example comes from a company on Claude Platform on AWS.

> Hello,
>
> Our admin has accepted the EFS terms. We have four requests.
>
> 1. Please confirm that our organization can offer EFS to our customers, and send us the remaining setup steps.
> 2. We would like to run the whole application under one user profile. We have created no user profiles so far. How should we proceed?
> 3. One customer wants to use its own bucket and key. We asked them to create nothing until we have the steps from you.
> 4. Could you send the eligibility list file?

**Why each request is worded this way**

The first request reflects the account team's central job on these two platforms: it confirms that the organization can offer EFS and supplies the steps that remain.

The second and third requests mention that nothing exists yet because the order matters. A single application-wide user profile needs a conversation with the account team before any user profile is created. For a customer-owned bucket and key, the company gets the steps first, and the customer creates resources afterward.

The fourth request has an alternative. A Claude Platform organization that is approved to offer EFS and has accepted the EFS terms can download the eligibility list with the API.

A fifth item belongs in the message if the company also wants EFS for its own team's work in an internal organization, since the account team handles that as well.